A podcast network has an agent that drafts show notes every night. When a show is cancelled, the developer revokes Google Cloud access and considers the nightly job retired. The job is a scheduled deployment, which starts sessions on a schedule, in Claude Managed Agents (beta) on Claude Models on Google Cloud (Anthropic managed).

Revoking Google Cloud access does not stop a scheduled deployment on this platform. The deployment itself has to be paused or archived.

Pausing stops new scheduled runs and still allows manual runs, which would suit a show on a break where someone occasionally triggers a draft by hand. Archiving ends the schedule permanently, which fits the cancelled show. In both cases, sessions that are already running keep running. If tonight's session is in progress, the developer also sends it a `user.interrupt` event to stop the model response.